**Troubleshooting order for `--web`**

If `ant beta:sessions connect --web` (`ant` CLI 1.32.0 or later) fails to show the Claude Managed Agents session viewer, work through these steps on the machine that runs the CLI:

1. Paste the printed URL into a browser's address bar within 2 minutes of printing.
2. If that fails or the time has passed, press Ctrl+C, rerun with `--no-browser`, and paste the new URL.
3. If the new URL also fails, press Ctrl+C and run without `--web` for the terminal view.

With no browser on the machine, go directly to step 3, since the local server accepts no connections from other machines.